Halfway through improving a Claude-powered dispatcher for a heating repair firm, a developer corrects a scoring rule that had been penalizing valid boiler diagnoses. His plan is to use the corrected rule from the next run onward and leave old scores alone.

Eval hill-climbing on Claude Platform attaches three follow-up steps to a mid-run rubric change. Re-grade everything: every variant is scored again from stored outputs. Quantify the shift: before overwriting, compare old and new grades for how many cases moved and whether the variant ranking changed. Then decide, with the app's owner, whether the rounds already run still stand.

If the previous best is still best and its lead over baseline held, the loop continues. If the ranking flipped or the lead collapsed to noise, he shows the before/after table and proposes restarting from baseline.